# Incident review: a worker dropped its session during a key replacement

This example review concerns a self-hosted Claude Managed Agents server on Kubernetes and three worker processes that the team ran itself.

**Background.** The team had created its own environment key for those workers. The Helm charts renew only the key that they created, so this one needed replacing with `cma-server-admin`, the admin CLI at the top of the release archive.

**What happened.** With a port-forward to the server running and `ANTHROPIC_API_KEY` holding the server API key, the operator minted a second key for the same environment:

```bash
echo "$ANTHROPIC_API_KEY" | ./cma-server-admin mint-key \
  -base-url http://127.0.0.1:8400 -env env_01595EKxaaTTGwwY3kyXdtbs -key-file -
```

The CLI printed the key, with its ID and expiry on standard error. The operator set it as `ANTHROPIC_ENVIRONMENT_KEY` for two processes and restarted them. Next, `list-keys` with the same `-base-url`, `-env` and `-key-file` flags gave the old key's ID, and the operator revoked it:

```bash
echo "$ANTHROPIC_API_KEY" | ./cma-server-admin revoke-key \
  -base-url http://127.0.0.1:8400 -env env_01595EKxaaTTGwwY3kyXdtbs \
  -key-id etok_01AbCdEfGhIjKlMnOpQrStUv -key-file -
```

The third process had been missed. It got a `401` error and gave up the session that it was serving.

**Cause.** Each command was correct, but the revocation came too early. The sequence is to mint, then move and restart every process that polls, and then revoke once no worker uses the old key.

**Changes.**

1. The runbook lists every polling process, and each one is confirmed as restarted on the new key before anyone runs `revoke-key`.
2. It also notes that an operator who reaches the server at another address passes that address as `-base-url` and needs no port-forward.